**Letting the primary thread consult an advisor model**

Whether a session's primary thread may consult an advisor model is a configurable choice in the beta Claude Managed Agents API, and it has two states, enabled and disabled. The parameter type that expresses the choice is `BetaManagedAgentsMultiagentAdvisorParams`, shown below with its two variants. Without the `Params` suffix, the same setting is called `BetaManagedAgentsMultiagentAdvisor`.

```
BetaManagedAgentsMultiagentAdvisorParams =
  BetaManagedAgentsMultiagentAdvisorEnabledParams
  or BetaManagedAgentsMultiagentAdvisorDisabledParams
```